**Testing whether runbook steps stay in order**

Participants in Anthropic's `agent-sdk-workshop` can check how much an on-call agent's orderly progress through a runbook depends on a single component. The method in the SRE / Incident Response Agent breakout is to take that component out and observe whether the agent remains systematic or jumps between steps. The workshop poses this as an open question to try. The component to drop for the experiment is `procedure_runner`.